Qualitative findings can be checked against usage data and behavioral metrics, and identified pain points can have their impact quantified. In Anthropic's Design plugin, these two steps are conditional: Claude is directed to take them during `/research-synthesis` if a product analytics connector is connected. The skill's file in anthropics/knowledge-work-plugins refers to this connector as `~~product analytics`.